Voice mode, the spoken conversation feature in Claude, is useful for practicing and learning. Before an interview, a negotiation or a hard conversation, you can ask Claude to play the other side and throw follow-up questions you did not prepare for. For language practice, you can hear how something is pronounced and try it yourself in a real back-and-forth. Voice mode works in many languages beyond English, and those languages are in beta.